**I've got a task ID from an MCP server. How do I sign up for pushed updates on it?**

Send a `subscriptions/listen` request and put the ID in `params.notifications.taskIds`. That is how the MCP Tasks Extension (SEP-2663, created 2026-04-27) has clients begin listening for task status notifications; it points to SEP-2575 for the subscription request. The field is an optional array of strings, so one request can name several tasks. In TypeScript:

```typescript
export interface SubscriptionsListenRequest extends Request {
  method: "subscriptions/listen";
  params: {
    // Other existing fields...
    notifications: {
      taskIds?: string[];
      // Other existing fields...
    };
  };
}
```

Your client must declare the `io.modelcontextprotocol/tasks` extension capability as well; otherwise the server has to reject the request with a JSON-RPC error. Updates arrive as `notifications/tasks`.